Anthropic lists Claude Opus 4.8 as "Active (legacy)". The model remains available to call, and its retirement will come no sooner than May 28, 2027. That date falls one year after the model's release on May 28, 2026. Claude Opus 5.6 is now the current Opus model, and Anthropic says that developers using Claude Opus 4.8 should consider migrating to it.